Some rows would match only if a suggested correction were accepted, and the claude-for-manufacturing plugin leaves those rows out of the join until approval arrives. The corrections in question belong to mismatch classes 2 to 5. While waiting, the row is marked `proposed_normalization`; after a yes, it changes to `normalized`. Together with `matched`, `unmatched` and `duplicate`, these make up the five values of the consolidated dataset's `join_status` column.